**An `agent-complete` label after 7 seconds and no code**

A GitHub issue labelled `agent-complete` roughly 7 seconds after a session began, with nothing written, was a failure seen when deploying the long-horizon coding agent demo. The label came from `release_github_issue()`, called by the monitoring loop in `bedrock_entrypoint.py` once it noticed the subprocess was gone. That subprocess had ended with exit code 0 because `main()` returned after `SessionManager.get_project_prompts_dir()` raised `FileNotFoundError` in a target repo lacking a committed `prompts/` directory. The root cause given in LEARNINGS.md of the archived anthropics/riv2025-long-horizon-coding-agent-demo repository is that the `PROJECT_ROOT` environment variable was not set.